Supplier data sheets for an electronics parts catalog all use different attribute names: one lists voltage, another thread size, another color. The developer wants Claude to capture whatever attributes appear, but he can't name them ahead of time.

Structured outputs, the Claude API feature that makes a response follow a JSON schema, lets Claude return only the object keys that the schema lists, since `additionalProperties` must be `false`. For unknown keys, the shape that works is an array in which every item has a `key` and a `value`:

```json
{
  "type": "array",
  "items": {
    "type": "object",
    "properties": {
      "key": { "type": "string" },
      "value": { "type": "string" }
    },
    "required": ["key", "value"],
    "additionalProperties": false
  }
}
```

The attribute name becomes data in `key`, so each sheet can yield different names. His own code can then turn the array into a lookup table.